**Q: What template does `/review-contract` use for each redline?**

The skill in Anthropic's knowledge-work-plugins Legal plugin lays out each proposed contract edit in six fields: Clause, Current language, Proposed redline, Rationale, Priority and Fallback.

```
**Clause**: [Section reference and clause name]
**Current language**: "[exact quote from the contract]"
**Proposed redline**: "[specific alternative language with additions in bold and deletions struck through conceptually]"
**Rationale**: [1-2 sentences explaining why, suitable for external sharing]
**Priority**: [Must-have / Should-have / Nice-to-have]
**Fallback**: [Alternative position if primary redline is rejected]
```

The current language must be an exact quote from the contract. The rationale stays at one or two sentences that can be shared externally, and priority takes one of three values. Fallback holds the position to offer if the counterparty rejects the primary redline.